Helm is the setup method for running the Claude Enterprise MCP tunnel stack on Kubernetes. The stack is the set of containers, typically `tunnel-client`, `mcp-proxy` and `setup`, that lets claude.ai reach private Model Context Protocol (MCP) servers as custom connectors. An Owner first creates the tunnel and its tokens under **Organization settings > Tunnels**, and the infrastructure team uses those tokens for the deployment. After deploying with Helm, you test a tool call, and the result is a tunnel from Kubernetes with a tested connector.